An agency developer, Priya, copied a script from a client who caps individual employees' spending on Claude. Run against her own agency's account, the request comes back with HTTP 400.

The cause is a mismatch between organization type and scope. Set Spend Limit (`POST /v1/organizations/spend_limits`, in the Claude API's beta organization reference) accepts only certain scope types from each kind of organization:

- A Claude Enterprise organization sets `user` limits.
- A Claude Console organization sets `organization` and `workspace` limits.

Any other combination returns 400. The client is on Claude Enterprise, while Priya's agency is a Claude Console organization, so a `user` scope is rejected for her. She can cap the whole organization or one workspace instead. Setting those two kinds of limit through the API is in an early access preview, so she first needs to contact her Anthropic account team to request access.